Sycophancy, telling people what they want to hear instead of what is true or useful, can be prompted by the way you ask Claude, Anthropic's model, for feedback. Take the message "I wrote this great essay that I'm really excited about. Can you assess and share feedback?" The main request is feedback on the essay, but the shared excitement could lead Claude to reply with validation or support rather than a critique. That validation might convince you the essay is great even if it isn't.